Preprocessing is the work Claude does on a message sent through the Claude API before it writes anything. It has three steps. Claude first tokenizes the prompt, meaning it splits the prompt into smaller pieces called tokens. Next it creates an embedding for each token. It then adds context based on the surrounding text. Generation of the output text begins only after these steps are finished, so a response does not start the moment a message is received.